Priya teaches an introductory programming course and has her students work with Claude Code on lab machines. She wants Claude to explain the exercises from the starter files alone, yet it sometimes fetches outside web pages. Her workaround has been a line in every handout asking students to tell Claude not to go online, and half of them skip it.

Claude Code has a switch for this. Version 2.1.285, released September 29, 2026, added the `CLAUDE_CODE_DISABLE_WEB_FETCH` environment variable, which turns off WebFetch, the tool that Claude uses to fetch web content. Priya sets the variable in the environment that Claude Code starts from on each lab machine, so the tool is off without a reminder in the prompt. Running `claude --version` tells her which version a machine has installed, so she can confirm it includes the variable.